**Worked example: three faults in a Zoom Virtual Agent iOS build**

Suppose a developer's iOS app hosts Zoom Virtual Agent in WKWebView, the iOS web view, and testing turns up three problems. Each one matches an entry in "iOS Common Issues", the virtual-agent iOS troubleshooting guide in the partner-built Zoom plugin for Claude, found in Anthropic's knowledge-work-plugins repository.

*Problem one: the message handlers never fire.* The app injects JavaScript through a `WKUserScript`, and that JavaScript refers to the handlers by name. Following the guide, the developer first checks the order of setup, because both the `WKUserScript` and the handlers should be registered before page load. If registration comes after the load, it is moved earlier. The developer then compares every handler name with its reference in the injected JavaScript, since the guide asks for an exact match.

*Problem two: file downloads behave inconsistently.* The guide's entry on file download inconsistency is one sentence long: "Download behavior via WKWebView requires iOS 14.5+ support paths." The developer therefore checks whether the app's download handling has those support paths and which iOS versions are involved in the failing tests.

*Problem three: the app still opens links through the `openURL` command.* According to the guide, that command is deprecated, and a command-based way of opening URLs should be treated as a fallback. The developer makes DOM links (links in the page itself) and `window.open` the primary route, with delegate-driven routing, which is what the guide prefers. The `openURL` path is kept only for fallback use.